A junior accountant tries to load a batch of manually recorded transactions into TRES Finance from a CSV file, and the upload fails with an error about a missing required column. His file has a column called `wallet_address`, which looks sensible but is the wrong name. TRES expects exact display names, in this case `Organizational Wallet`.

The TRES Finance plugin for Claude Code includes `tres-upload-tx-header-validation` for uploads that fail with missing required column errors. The skill validates or fixes the header row of TRES bulk manual transaction and sub-transaction CSV uploads. It documents both the exact display-name columns and the column order, so the accountant can have his header row checked or corrected before he tries the upload again.